Yusuf volunteers on an open-source transit map and is starting a feature that will take several sittings. He wants to know which shortcut to use at which stage, from the first saved change to tidying up afterwards.

The README of Anthropic's Commit Commands Plugin for Claude Code lays out a feature branch workflow. He runs `/commit`, which creates a commit with a generated message, repeatedly as the feature develops. When he is ready to create the pull request, he runs `/commit-push-pr`, which commits, pushes and opens it.

```bash
# Develop feature across multiple commits
/commit  # First commit
# More changes
/commit  # Second commit
# Ready to create PR
/commit-push-pr
```

The maintenance workflow comes later. After several PRs are merged, `/clean_gone` removes local branches already deleted from the remote.

```bash
# After several PRs are merged
/clean_gone
# Clean workspace ready for next feature
```